**One-line difference between regular tool use and programmatic tool calling?**

It comes down to the destination of each tool result.

With standard tool use in the Claude API, every result enters Claude's context, and Claude reasons over it before making the next call. With programmatic tool calling, Claude writes a script that runs in the code execution container, and each result returns to that running script instead. Only the script's final output reaches Claude.

Take a task that fetches weather for a list of cities and reports the warmest one. Standard tool use places every city's reading in the context window. In the programmatic version the script holds the readings, compares them, and returns only its final answer to Claude.